A museum's audio-guide backend needs Anthropic to verify its SPIRE-issued tokens, which means the signing keys must be published over HTTPS. The museum's two-person team has no load balancer and wonders how to get a certificate in place.

For Workload Identity Federation in `discovery` mode, the SPIRE OIDC Discovery Provider serves the discovery document and the JSON Web Key Set (JWKS). It is a separate service, absent from a default SPIRE install. TLS can terminate in its built-in ACME support, which suits this team, or in a load balancer placed in front of it.

```text
domains = ["oidc-discovery.prod.example.com"]

server_api {
    address = "unix:///run/spire/sockets/private/api.sock"
}

acme {
    email        = "platform@example.com"
    tos_accepted = true
}
```

The hostname under `domains` must be the one in SPIRE Server's `jwt_issuer` URL, and with `server_api` the provider must be able to reach that socket.